**Shell output and file edits: which block is which?**

*Code execution tool, Claude API. Two similar-looking result types. Difference?*

They match the two abilities that come with the code execution tool. Declaring it gives Claude `bash_code_execution` for running shell commands and `text_editor_code_execution` for creating, viewing and editing files.

- `bash_code_execution_tool_result` holds code execution output. Check its `return_code` to learn whether the run succeeded or failed.
- `text_editor_code_execution_tool_result` holds the results of file operations.

If Claude creates a Python script in the sandbox and then runs it from the shell, the creation is reported in a `text_editor_code_execution_tool_result` block. The output of the run appears in a `bash_code_execution_tool_result` block, where `return_code` tells you the outcome.